**Research and usage limits**

Research, the multi-search feature on paid Claude plans (Pro, Max, Team, and Enterprise), is subject to the same usage limits as standard Claude conversations. Those limits can run out sooner, however. During a research session Claude retrieves multiple sources and provides comprehensive responses, and this can use up a user's limits faster than a normal conversation does. Research is available in Claude on the web, Claude Desktop, and Claude Mobile.